**Which Canvas setting is set to Public for Claude for Education**

**Public** is the value a Canvas administrator selects for one option while creating the LTI key that links Canvas to Claude for Education. To find the option, look under **Additional Settings** during key creation in Admin -> Developer Keys. The toggle is named Privacy Level, and the key it applies to is the Claude LTI Developer Key.